A developer at a code-review startup sends a trial request on the Claude API through the workspace reserved for customers who qualify for zero data retention (ZDR). It targets a model covered by the company's Platform Zero Data Retention terms, and it fails. A colleague suggests switching on 30-day retention in that workspace to make the failure go away.

That request is actually the correct test of whether ZDR access is on. Until access is on, it comes back as a `404` or as the `400` error for model-specific data retention requirements. The failure is expected while access is still off.

The colleague's fix should be refused: 30-day retention must not be turned on in the eligible customers' workspace to clear the error, since that workspace is the one meant to run without it. If the error persists, or if the workspace already has standard data retention, the developer contacts the Anthropic account team.